**Q: I run our office network. A developer gets "Remote credentials fetch failed" from Claude Code Remote Control. Could the firewall be responsible, and what has to be reachable?**

Yes, a firewall or proxy blocking the outbound HTTPS request is a common cause. Remote Control, which connects claude.ai/code or the Claude mobile app to a local Claude Code session, requires access to the Anthropic API on port 443.

Ask whether the developer also sees `Session creation failed — see debug log`. If so, the failure happened earlier in setup. To find that error, have them start a session with a debug log and search the log for `code-session`:

```bash
claude --remote-control --debug-file claude-debug.log
```